# Troubleshooting: An MCP Client Mishandles Resource Content

**Symptom.** An application connected to Claude through the Model Context Protocol (MCP) reads a resource from an MCP server, but the content is processed wrongly. For example, JSON arrives and is treated as plain text, or text arrives and the client tries to parse it as JSON.

**Background.** MCP resources expose read-only data. In the MCP request-response flow, a user's query goes through an MCP client to external services, and the result comes back to Claude. The fault can sit on the server side or the client side of that path, so check each in turn.

**Check 1: the server.** Open the built-in MCP Server Inspector, the browser-based interface for testing and debugging an MCP server. If the server misbehaves there, fix the server before touching the client.

**Check 2: the kind of resource.** MCP has direct resources and templated resources. A direct resource is addressed by a static URI. A templated resource has parameters. Confirm which kind the client is reading and, for a templated one, that the request supplies the parameters.

**Check 3: MIME type handling in the client.** A MIME type is a label for the format of a piece of content. An MCP client that reads resources must handle MIME types properly for both JSON content and text content. A client written with only one of the two formats in mind matches the symptom above; add handling for the other.

**Related mistake.** If the application is trying to change data through a resource, MIME handling is not the cause, because resources are read-only.